In a channel shared with another company through Slack Connect, Claude Tag works without memory, skills, repositories or workspace search. From the workspace and organization levels, the only thing that reaches it is a bundle attached specifically for Slack Connect channels. Choosing the broader-sounding option does not lift these limits: they apply whichever value lets Claude Tag answer there, `Channel only` or `Full access`, under `How should Claude work in channels with guests`.